**Q: Once I OK the first email in grow-pipeline, the follow-ups are covered and go out on schedule, yes?**

No. Under the `grow-pipeline` skill in Anthropic's Small Business plugin, approval for message one is not approval for the follow-ups. Those must be confirmed separately or left as drafts.

Sending needs an explicit yes for each specific batch, and the request for that yes has to state four things:

- how many messages
- to whom
- on what schedule
- from which account

Until the owner gives that batch approval, the outreach that `outreach-composer` wrote stays in draft form and nothing is sent.